`gcloud auth application-default login` is the gcloud CLI command a developer might need to run to set up Application Default Credentials. Those Google Cloud credentials are what the Anthropic SDK client authenticates with on Claude Models on Google Cloud (Google managed), the Claude offering on Agent Platform that Google operates.

```bash
gcloud auth application-default login
```